**Only 20 results came back from `/v1/organizations/analytics/cost`. Where's the rest? Using curl.**

Twenty is the default `limit` on the beta Usage and Cost Analytics API. It counts rows, and you can raise it to 1,000. To read the remainder with curl, look at `has_more` in the response. While it is true, send the same request again, with every parameter unchanged, and add `page=<next_page>`, filling in the `next_page` value from the response you just received.

A page from `/cost` can hold more rows than your `limit`. When you split costs by `cost_type` or `token_type`, the additional rows created by that split aren't counted against the limit, so don't treat `limit` as a hard cap on response length there.